# Troubleshooting Claude for Excel setup

Claude for Excel is the add-in that brings Claude into Excel. The entries below cover problems met while deploying and using it.

## Deployment fails on the Integrated apps page

**Likely cause:** The admin's role was activated through Microsoft Entra Privileged Identity Management (PIM). The Integrated apps page in the Microsoft 365 Admin Center does not recognize PIM-activated roles. This is a known Microsoft issue, tracking ID 11126536.

**Workaround:** Run the deployment from an admin account whose required role is assigned as permanently active, not PIM-eligible. The issue does not stop individual users from installing the add-in themselves.

## "Let users access the Office Store" is disabled

Use the custom manifest XML file for deployment. The Excel manifest is at https://pivot.claude.ai/manifest-excel.xml. Download it, then upload it by following the custom manifest deployment steps.

## A user's Excel or macOS version may be too old

Compare the installation with the supported list. Excel on Windows needs a Microsoft 365 subscription and build 16.0.13127.20296 or later. Excel on Mac needs version 16.46 or later, build 21011600 or later, along with macOS 13.3 or later. Excel on the web is also supported, and it is the route for anyone on an earlier macOS version, opened in a current browser.

## Chat history or uploaded skills have disappeared on Windows

Some Windows users were left without their chat history and uploaded skills in the Claude add-in after the Microsoft 365 updates of September and October 2026. Anthropic and Microsoft are working to solve it.